**What counts as a "wrong tunnel" when cleaning up a Claude Enterprise MCP tunnel domain or ID fix? Only one of our added Docker Compose hosts had the other tunnel's ID.**

That is enough. Another tunnel is involved when any one of these is true:

- Your install, or a host added to it, used that tunnel's ID or tokens.
- The setup component ran for that tunnel.
- That tunnel lists your install's certificate authority (CA).

An added host with the other ID meets the first condition, so you do the two conditional cleanup steps: compare CA fingerprints, then have an Owner revoke the unused credentials on the wrong tunnel's page. When none of the three holds, skip both. On a research preview tunnel, this applies only from release 3.0.0.